A team lead's company has a Business Associate Agreement (BAA) with Anthropic and still runs the earlier HIPAA setup for Claude Code (local mode) and Cowork (local mode). One engineer asks to start coding sessions in the cloud instead of on his laptop, reasoning that the same agreement must apply.

It doesn't yet. The BAA covers two Claude Code features, cloud sessions and Remote Control, only once both of these things are true: the organization has the unified HIPAA configuration applied, and an Owner has turned the feature on. The earlier configuration is enough for local sessions in the Claude Code CLI or the Code tab in Claude Desktop with a Claude for Enterprise account, but not for these two.

The team lead therefore asks for the unified HIPAA configuration to be applied, and for an Owner to switch on cloud sessions. Remote Control needs those same two conditions met.